At a small game studio, Tomás keeps the team's Claude Code plugins in a shared folder. Colleagues added it with `/plugin marketplace add /Volumes/shared/claude-plugins` and load his level-scripting plugin in place from there. On Monday he saved a half-finished edit without touching the release number, assuming nobody would get it. By Tuesday, two designers were running it.

This is how Claude Code treats a plugin that users load in place from a marketplace they added from a local path. The plugin's `version` field doesn't control such an install. Claude Code loads the maintainer's current files at every session start, whatever the version string says.

For Tomás, leaving `version` unchanged holds nothing back, and increasing it isn't needed to deliver a fix. Whatever plugin files are in place when a designer starts a Claude Code session are the files that session loads.